**Worked Example: Tracing "What is quantum computing?" Through the Anthropic API**

A user types "What is quantum computing?" into a chat app built on `claude-haiku-4-5` and clicks Send. Like every interaction with Claude through the Anthropic API, this one passes through five phases.

**Phase 1, request to server.** The web or mobile app sends the question to the developer's own server.

**Phase 2, request to the Anthropic API.** The server puts the text inside a "user" message, puts that message in a list of messages, and sends the request.

**Phase 3, model processing.** Claude splits the input into tokens, the small chunks it works with. Here they can be pictured as "What", "is", "quantum", "computing", and "?". In general, tokens may be whole words, parts of words, spaces, or symbols. Each token becomes a list of numbers called an embedding, which is refined according to context. An output layer then calculates probabilities for the next word. An illustrative set for the first word looks like this:

| Candidate | Probability |
|---|---|
| Quantum | 30% |
| Great | 23% |
| Are | 19% |
| What | 10% |
| This | 10% |
| To | 8% |

"Quantum" leads, but it is not guaranteed to be chosen. Claude mixes probability with controlled randomness so that responses are natural and varied. Whichever word is selected joins the sequence, and the entire process runs again for the following word.

**Phase 4, response to server.** The output text returns to the server in an "assistant" message.

**Phase 5, response to client.** The server forwards the text, and the answer appears in the chat window.